**Questions and answers before a first Claude Managed Agents cloud session**

*Where does the agent's code run?*
In a `cloud` environment, it runs in a cloud sandbox: an isolated Linux container on infrastructure that Anthropic manages. Programming languages, databases and utilities are already in place, so the agent can start using them with no installation step.

*Does a self-hosted sandbox have the same contents?*
No. The pre-installed software and the machine specifications below describe `cloud` environments only. A self-hosted sandbox runs on your own infrastructure and has whatever your worker provides.

*What kind of machine is it?*
The operating system is Ubuntu 24.04 LTS and the architecture is x86_64, also called amd64. Memory goes up to 8 GB and disk space goes up to 10 GB.

*Can the sandbox reach the network?*
That depends on the network mode, which is either `unrestricted` or `limited`. The mode is set on each environment, so two environments can differ.

*Is this generally available?*
Claude Managed Agents is in beta, and that status covers its cloud sandboxes. The beta header is `managed-agents-2026-04-01`.

*Which platforms offer it?*
Three platforms offer it, each in beta: the Claude API, Claude Platform on AWS, and Claude Models on Google Cloud (Anthropic managed).

*Is it eligible for zero data retention (ZDR)?*
Managed Agents is not eligible for ZDR. The one exception is self-hosted Managed Agents under Legacy ZDR.

*How long does a session transcript last?*
A session is a stateful resource, and its transcript persists until you delete it.